**Skill endpoints in the Claude API beta**

Create Skill, List Skills, Get Skill and Delete Skill are the four Claude API beta endpoints that act on skills themselves. The first two share the collection path `/v1/skills`, with POST for creating and GET for listing. The last two share a path that ends in the skill's identifier, `skill_id`, with GET for reading and DELETE for removal.

```
POST   /v1/skills
GET    /v1/skills
GET    /v1/skills/{skill_id}
DELETE /v1/skills/{skill_id}
```